**Decision guide: which version of the Anthropic TypeScript Vertex SDK do you need?**

To choose a minimum version of Anthropic's TypeScript package for Google Vertex, find each requirement below and take the highest version among them.

*Where will requests go?*
- The global endpoint was added in 0.13.0 (2025-08-05).
- The US multi-region endpoint was added in 0.15.0 (2026-04-03).
- The Vertex EU region was added in 0.16.0 (2026-04-10).

*Which model do you call?*
- The model `claude-sonnet-5-5` was added in 0.20.0 (2026-09-28).
- Support for claude-3.7, along with thinking, dates from 0.7.0 (2025-02-24).
- Claude Opus 4.1 was marked as deprecated in 0.17.0 (2026-06-05), which is worth weighing before building on it.

*Which API features do you use?*
- The method `beta.messages.create()` first appeared in 0.5.0 (2024-10-22).
- Token counting followed in 0.6.0 (2024-12-17).
- The `execution_identity` addition to Managed Agents agents came in 0.21.0 (2026-10-14).
- Message threads were added in 1.1.0 (2026-10-22).

Consider a team that wants the EU region, token counting and `claude-sonnet-5-5`. The three requirements point to 0.16.0, 0.6.0 and 0.20.0, so the model sets the floor at 0.20.0. A second team that uses the US multi-region endpoint and message threads gets 0.15.0 and 1.1.0, and it needs 1.1.0. That team also takes on version 1.0.0 (2026-10-21), whose support for API version 2026-10-21 was marked as a breaking change. For a third team that needs only the global endpoint and `beta.messages.create()`, the floor is 0.13.0.